Qt5 is required by the Zoom Video SDK for Linux, and it comes bundled with the SDK, so system Qt5 should not be installed. The Zoom plugin's `video-sdk/linux` skill marks this requirement as critical. It says to copy the libraries from the SDK samples' `qt_libs/Qt/lib/` folder into `lib/zoom_video_sdk` and then create a symlink for each Qt5 library:

```bash
cd lib/zoom_video_sdk
ln -sf libQt5Core.so.5 libQt5Core.so
ln -sf libQt5Gui.so.5 libQt5Gui.so
# ... repeat for all Qt5 libs
```